**Q: Reading the single-agent-loop-kit support-desk plan, I noticed diagnostics is the one verdict it isn't highly confident about. What was decided, and why the hedge?**

A: The plan from the 2026-10-09 audit gave diagnostics the verdict `as-tool`, meaning it is called as a tool. Diagnostics reads a 900-line device log, a median of ~31,200 input tokens per call, and hands back five sentences. The main agent has no use for the full log. Confidence was medium because only 7 of the 900 lines matter (5 ERR, 2 WARN). If `fetch_device_logs` could filter by level, the read would drop to a few hundred tokens, and the better plan would be `fold` with a better tool. The plan left that question to the owner.